Sending a Slack message or an email is the kind of action that Evan Magnussen, Garner Health's platform engineering manager, set Claude Code not to approve automatically. Withholding approval for actions that communicate with other people was his single change to auto mode, the setting in which a classifier judges each action in place of a permission prompt. Apart from that, the classifier had required little tuning at Garner, according to Anthropic's August 2026 article "Running auto mode in production."